**One command to see whether data reaches your bucket**

A developer at a podcast-editing company has linked a Claude workspace to a Google Cloud Storage bucket and is clicking through folders, unsure which one would show that the link works.

The folder is `slab/`. With customer-owned storage in Enterprise Frontier Safeguards (EFS), in beta on Claude Platform, objects under `slab/` show that the workspace's Sealed Safety Data is arriving in your bucket. Send test requests with no sensitive data to the workspace, then list the folder. The path has the form `gs://<bucket_name>/<organization_id>/safeguards-data/slab/`, filled in with the `bucket_name` and `organization_id` values from the apply command that you ran during setup:

```bash
gcloud storage ls gs://acme-claude-retention/8a3f2c1e-5b7d-4e9a-a1c6-2f4e8d0b7c35/safeguards-data/slab/
```

If the command still stops with "One or more URLs matched no objects.", contact your Anthropic account team.